A recycling hauler's routing service needs two things on each call: a gateway key in `X-Gateway-Key` and a token in `Authorization`. The developer stored only the gateway key as a login for Claude and expected Claude to supply the token itself. Server logs show the token never arrives.

Claude Tag removes it. Whenever Claude's request matches a Bundle credential of type `bearer`, `basic`, `gcp_service_account_key` or `oauth2_jwt_bearer`, Claude Tag strips any `Authorization` header that Claude sent. This happens even when the credential itself uses some other header.

The fix is to put both headers in the `bearer` credential through the Claude Tag API, a beta for Claude Enterprise organizations only. Its `auth` becomes:

```json
{
  "type": "bearer",
  "headers": [
    {"name": "X-Gateway-Key", "value": "YOUR_KEY"},
    {"name": "Authorization", "value": "Bearer YOUR_TOKEN"}
  ]
}
```